A deal team assistant is planning how an anonymous company summary will be handled once it is written. The associate wants a Word file, the buyers need a copy to read, and a senior banker has asked whether it can exist as a slide.

The teaser skill in the Investment Banking plugin, published in Anthropic's GitHub repository anthropics/financial-services, lists its deliverables in the fourth and final step of its workflow. For a teaser, the anonymous one-page profile used in sell-side M&A, it produces a Word document (.docx) of one page with clean formatting. It also produces a PDF version for distribution, which is the copy for the buyers. A PowerPoint version on a single slide is optional, so the assistant can tell the senior banker that a slide is available but is not a required output.